**When do we actually have to turn Claude Tag read-only mode off, and who does it?**

You need it off when a change is refused by hand and the Claude Tag API (beta, Claude Enterprise organizations only) can't make it either. Those changes are missing from the API whether the mode is on or off, so an organization owner must turn the mode off first. Examples include:

- Attaching a Bundle to a group direct message
- Disconnecting a Slack workspace or Enterprise Grid
- Making a refused setting change, such as to `guest_policy`, on the Slack defaults (Claude Tag's **Slack** page in claude.ai)

For as long as the mode is off, people can replace any setting or Bundle attachment.